**With compaction on, I need a plain string for my UI. Can that same string go into `messages` for the next turn?**

Keep the two separate. Compaction, the beta Claude API feature that summarizes earlier context on the server (Fable / Mythos 5/5.1/5.2, Opus 4.6+, Sonnet 4.6+), returns a `compaction` block inside `response.content`. Later requests must include that block, and a history made of text strings loses it.

In Python, store the full content list, then pull out the text for display:

```python
messages.append({"role": "assistant", "content": response.content})

display_text = next(block.text for block in response.content if block.type == "text")
```

The first line preserves every block for the next request. The second selects the first `text` block by type for your interface.